`ant auth login --profile admin --scope "org:admin"` is the fallback form of the admin sign-in for Claude's `ant` CLI. Use it when the `--admin` form fails with `This organization doesn't allow signing in without an API key`, rerunning the commands with the flag swapped:

```bash
unset ANTHROPIC_API_KEY
ant auth login --profile admin --scope "org:admin"
export ANTHROPIC_AUTH_TOKEN=$(ant auth print-credentials \
  --profile admin --access-token)
```

The token that results has a limit: it can manage your organization, but it can't call Claude.